An operations manager at an online travel company is about to approve an AI feature for launch. He has two worries: a bill that he cannot forecast, and a service that slows down once real customers depend on it.

For teams that run Anthropic's models through Claude on Google Cloud, Anthropic names two features that address these worries: dedicated capacity and prompt caching. According to Anthropic, the two control costs and maximize reliability, so that production workloads run fast and stay predictable. Anthropic lists them under the heading "Optimize performance and efficiency" on its Claude on Google Cloud page. The manager can therefore ask his engineers two specific questions before launch: whether the feature will use dedicated capacity, and whether it will use prompt caching.